Owen hands long refactoring jobs to Claude Code cloud sessions and notices that his progress pane shows up with a picture missing. The pane comes from a mod, a plugin whose hooks (event handlers) run inside Claude Code and can draw in its interface.

In a cloud session, a mod's hooks run only for a plugin that reaches the cloud session. What the mod draws shows in the Desktop app and at claude.ai/code, for sessions started from either one or with `claude --cloud`. `Image`, `Client`, and terminal-only elements don't appear there, which explains the missing picture, so Owen should build the cloud view of his pane without relying on them. One exception removes drawings entirely: if an organization uses the unified HIPAA configuration, cloud sessions don't show what mods draw.